A city, a region, a country or a time zone can be attached to web searches in Claude Managed Agents, singly or combined, but an object holding only `"type": "approximate"` is not enough. Write the country as an uppercase two-letter ISO 3166-1 code such as `US`, and the time zone as an IANA name such as `America/Los_Angeles`. These values belong in the `user_location` setting of `web_search`:

```json
"user_location": { "type": "approximate", "city": "Los Angeles", "timezone": "America/Los_Angeles" }
```